Step one of a wedding-photography CRM's setup guide reads "Pick your organization." A studio owner replies that no such step appeared, even though her account has both a Claude subscription organization and one for the API.

The guide describes Linked billing, a beta feature on the Claude API that bills the app's usage to the customer's Claude organization. Its approval page leaves out the **Select an organization** screen when the person belongs to only one Claude Platform organization. An organization that has nothing but a Claude subscription doesn't count as a Claude Platform organization. The studio owner therefore has just one that counts, and the page skips the choice. The guide should mark that step as something only some customers see.